**How long the Claude apps gateway keeps each developer's spend counters**

Thirteen months is the default lifetime of the running totals that the Claude apps gateway tracks for each principal, meaning each developer who uses it. These counters record how much has been spent so far in a period, in cents. Admins who want a different window change `admin.spend_retention_months`, and the gateway's hourly sweep applies it. The counters are held in the table named `spend`.